**`readMcpResource()` inputs and rejections**

`readMcpResource()` in the TypeScript Agent SDK (v0.3.280 or later) needs two things: the MCP server's name exactly as `mcpServerStatus()` reports it, and a URI with the `ui://` scheme, for example the `ui.resourceUri` that a tool declares in its `_meta`. It rejects in three cases: the URI uses another scheme, the server is an SDK MCP server hosted by your own application, or the server isn't connected. The init message's `capabilities` must include `mcp_read_resource_v1`.